Before writing any application code, Tomás, a freelance developer building a recipe-planning assistant, wants a quick terminal check of what his agents have available to remember things in on Amazon Bedrock.

One curl command against List Memory Stores (Amazon Bedrock), a beta endpoint of the Claude API, gives him that check. A memory store is a named Managed Agents resource whose ID attaches it to a session. With `AWS_REGION`, `AWS_ACCESS_KEY_ID`, `AWS_SECRET_ACCESS_KEY` and `AWS_SESSION_TOKEN` set in his environment, he runs:

```bash
curl https://bedrock.$AWS_REGION.amazonaws.com/anthropic/v1/memory_stores \
    -H 'anthropic-version: 2026-10-21' \
    -H 'anthropic-beta: managed-agents-2026-04-01' \
    --aws-sigv4 "aws:amz:$AWS_REGION:bedrock" \
    --user "$AWS_ACCESS_KEY_ID:$AWS_SECRET_ACCESS_KEY" \
    -H "x-amz-security-token: $AWS_SESSION_TOKEN"
```

The `--aws-sigv4` and `--user` options sign the request with his AWS keys, and the last header passes his session token. Because the command sets no query parameters, the defaults apply: up to 20 stores, newest first, with archived stores left out.